No version range, whether `^2.0` or `>=1.4`, can be met by a Claude Code plugin dependency from an `npm`, `archive`, or `command` source if its manifest declares no version. For these non-git sources, Claude Code reads the number to check from the dependency's own manifest. Before adding a constraint on such a dependency, make sure its `plugin.json` sets `version`.